**Worked example: writing up one candidate cause**

Suppose a machine is down and Claude, following the breakdown-diagnosis skill of the Claude for Manufacturing plugin, has three plausible causes. Every diagnosis opens with the skill's lockout line, and any safety flag comes before the causes. The causes are then ordered by likelihood, and each is written under the same three sub-headings in this order:

```
Evidence
First check
Expected fix and repair path
```

Under Evidence go the supporting findings, and the candidate is backed by actual work order numbers and close-out notes (technicians' free text), so the technician can read what was done last time. Assume one promising note turns out to have identical text on assets of different makes. That makes it a template, a default someone clicked. Claude shows it with the label "same text on N assets — not specific to this machine" and may mention it as a fleet-wide pattern, but does not cite it as this machine's evidence. Should the third candidate be left with no citation as a result, it is kept, labelled as a guess and marked as reasoning rather than evidence.

First check holds the cheapest and fastest test that would discriminate this candidate from the next. The skill treats this as the time-saver: ranking three causes is useful, while "naming the five-minute check that eliminates two of them is what shortens MTTR" (mean time to repair).

The last heading carries the expected fix and the repair path. All three headings are printed for every candidate, the leading one included, so a missing fix appears as an empty heading that a reader can see. The skill records why: a rerun found the leading candidate silently lacking an expected fix while candidate 2 had one.